Messages cache invalidation in the Claude API can be triggered by three request changes:

- a different value for `tool_choice`
- a different value for `disable_parallel_tool_use`
- a switch from images being present to absent, or the reverse

The messages level is the final one in the prompt caching hierarchy of `tools`, `system` and `messages`. Since a change invalidates its own level and whatever follows, nothing further down the order exists to be affected.